A freelance bookkeeper opens a client's profit-and-loss export. The headline block at the top shows no expenses, yet the line items underneath plainly include costs. She has to decide which part to believe.

Anthropic's Small Business plugin for Claude settles this for its skills in the file "Absent is not zero": "A summary object is a convenience, not a source." When a payload (the data a connected tool returns) offers both a summary and the rows that summary was computed from, the skill should total the rows itself. The reason given is that several connectors ship summaries that contradict their own rows.

The file records one such case: a P&L summary that omitted expenses led to a conclusion of zero expenses and 100% gross margin, while USD 984,591 of expenses sat in the rows below.